A "Contribution", as the Anthropic Terraform project's Individual Contributor License Agreement (CLA) v2.2 defines it, is any original work of authorship that the contributor intentionally submits to Anthropic, PBC for inclusion in, or documentation of, any of the products the company owns or manages. Modifications and additions to an existing work are included. The agreement refers to those products as the "Work".